# Writing the change request: an RCP exception for Anthropic

A cloud engineer setting up customer-owned storage on Amazon S3 for Enterprise Frontier Safeguards (EFS, in beta) often doesn't control the AWS organization's policies. Because another team usually makes the edit, the request should go out early. A useful ticket covers four points.

**Why it's needed.** Anthropic gets to the bucket by assuming IAM roles that we create, calling from its AWS account `804820989669`, and then acts in Amazon S3 and AWS KMS as those roles. A resource control policy (RCP) that denies AWS STS actions to principals outside our organization makes AWS reject those calls, and no trust policy on the roles can override that.

**When it can be closed without action.** If no RCP denies STS actions to outside principals, nothing has to change. If one does and it stays as is, **Test setup** in the Claude Console fails at the IAM roles and reports several failed checks.

**What to edit.** In the Deny statement that blocks outsiders, place the account beside the organization ID:

```json
"StringNotEqualsIfExists": {
  "aws:PrincipalOrgID": "o-exampleorgid",
  "aws:PrincipalAccount": "804820989669"
}
```

Where `aws:PrincipalAccount` already holds accounts, append the ID to that list; don't write a second line. If one of our Claude Platform workspaces also uses a customer-managed encryption key in AWS KMS and the statement denies KMS actions, add `915198916910` too, since Anthropic calls that key from that other account.

**How wide it is.** The `804820989669` line exempts every principal in that Anthropic account, for all actions and resources the statement covers. A narrower exception should be enough, but Anthropic has seen **Test setup** pass only with the account-wide form.